An SSH key or `known_hosts` entry that works in Git Bash may be absent when Claude Desktop on Windows connects through a named Git for Windows OpenSSH client, including a per-user installation. The reason is that Git Bash can keep its files in a different folder, while Claude Desktop's connection looks in `.ssh` under the user's Windows profile. System-wide SSH settings differ too: `%ProgramData%\ssh` isn't read by this client, which takes them from `etc\ssh` inside Git's folder.